**A reported attack that can't happen here**

Samuel, a site reliability engineer at a streaming startup, reads a vulnerability report describing an outsider calling an admin endpoint. In production a gateway blocks that route entirely, but the gateway's configuration isn't in the scanned code.

This gap is a known one in Claude Security (beta, Enterprise plans). Claude writes the project's threat model from the code, so it can miss deployment context and the patterns a company has accepted. The threat model is what Claude uses to decide what to flag and how to rate it, which makes it the thing to correct. Samuel opens the project's chat, tells Claude why the finding is wrong, and asks for an update, for example: "The gateway blocks all outside traffic to this endpoint, so this attack isn't possible. Please update the threat model."